Will a teammate need to contribute their knowledge, fix an answer from Claude, or carry the task forward during your absence? Then the request belongs in a Claude Tag channel from the start. None of that is possible in a direct message (DM), which only you can see. Moving a DM result to a channel later by pasting has a drawback: Claude does not learn from the corrections made to it.